**Q: I set `CLAUDE_CODE_SUBAGENT_MODEL` to `haiku` assuming it covers everything, yet Explore and Plan haven't switched. Is this a bug?**

That's expected behavior. On its own, `CLAUDE_CODE_SUBAGENT_MODEL` has no effect on the model used by Explore and Plan, two of the subagents built into Claude Code. To move them, pair it with `CLAUDE_CODE_SUBAGENT_MODEL_FORCE` set to `1`, which needs Claude Code v2.1.257 or later:

```json
{
  "env": {
    "CLAUDE_CODE_SUBAGENT_MODEL": "haiku",
    "CLAUDE_CODE_SUBAGENT_MODEL_FORCE": "1"
  }
}
```

Be aware that the force switch reaches beyond Explore and Plan. It applies the model to your custom subagents, teammates, and workflow agents as well, and Claude Code ignores the `model` field in subagent definitions while it's on.